Before a market report goes to clients, analyst Jonas checks every claim against a folder of supporting documents. He does it line by line, and he would like a second reader whose job is to doubt the first reader's conclusions.

A dynamic workflow started from the Claude Agent SDK fits this task. The Claude Cookbook recipe "Orchestrate subagents at scale with dynamic workflows" (July 2026) triggers a dynamic workflow from the Agent SDK to fact-check a report against source documents. The work is divided among subagents, which are helper agents under the workflow, and they run in parallel. They come in two roles: verifier subagents and skeptic subagents. Jonas's inputs match the recipe's inputs, namely one report to check and the documents to check it against.